For a language-learning game, a developer wants Claude to produce example sentences for many vocabulary words in one job, and he needs to know how to describe a single word's prompt. With the Message Batches API in the Anthropic C# SDK, a batch is defined by `BatchCreateParams`, and every entry in its `Requests` list has two parts. `CustomID` is a string label that he chooses, such as "req-1". `Params` is an object with the message parameters: here the model, the token limit and the messages.

```csharp
var parameters = new BatchCreateParams
{
    Requests =
    [
        new()
        {
            CustomID = "req-1",
            Params = new()
            {
                Model = "claude-opus-5-6",
                MaxTokens = 1024,
                Messages = [new UserMessageParam { Content = "Hello" }],
            },
        },
    ],
};
```

`Model`, `MaxTokens` and `Messages` sit inside `Params`, while `CustomID` sits beside it. He swaps "Hello" for each word's prompt.